Tool use system prompt sizes on the Claude API, for requests that provide at least one tool with `tool_choice` set to `auto` or `none`, are listed below. The API adds this prompt automatically and bills its tokens.

| Claude models | Tokens |
| --- | --- |
| Opus 5.6, Sonnet 5.6 | 285 |
| Opus 5.5, Opus 5, Sonnet 5.5, Haiku 5.5 | 286 |
| Opus 4.8 | 290 |
| Opus 4.1, Opus 4, Sonnet 4 | 313 |
| Sonnet 5 | 354 |
| Opus 4.5, Sonnet 4.5, Haiku 4.5 | 496 |
| Opus 4.6, Sonnet 4.6 | 497 |
| Opus 4.7 | 675 |